Official economic data, calendars of economic releases and the actual times at which releases came out are what one Claude marketplace listing advertises for macro and foreign exchange (FX) work. The same description adds three further items: charts linked to their sources, replays of releases and FX backtests. The plugin described in those terms is FXMacroData.